**Is there something in Anthropic's financial-services repo that turns our firm's PowerPoint template into a thing Claude can reuse?**

Yes. The GitHub repository anthropics/financial-services includes a slash command called ppt-template, which belongs to the financial-analysis vertical plugin. A vertical plugin there is a bundle of skills, slash commands and data connectors for one area of financial services. The command is defined in `plugins/vertical-plugins/financial-analysis/commands/ppt-template.md`.

Its job is to take a PowerPoint template file that you provide and create a reusable, self-contained PPT template skill from it. The description in the command file reads: "Create a reusable PPT template skill from a PowerPoint template file".